One 403 from a Claude Compliance API delete calls for contacting your Anthropic representative, should you need the content removed, and for not retrying. It arises with projects in the new projects experience and their files, when an organization within the key's reach has settings that bar deleting that kind of project through the API. The `permission_error` carries the code `organization_compliance_restricted` in `error.details.error_code`.